The backend of a multiplayer text-adventure server is written in asynchronous Python. Its developer has been running an ordinary blocking loop in a side thread just to show players Claude's narration piece by piece, and he would like to delete that workaround.

The Claude API Python SDK has an async form of streaming that mirrors the synchronous one. It calls the same `messages.stream()` helper on an async client, with `async with` in place of `with` and `async for` in place of `for`:

```python
async with async_client.messages.stream(
    model="claude-opus-5-6",
    max_tokens=64000,
    messages=[{"role": "user", "content": "Write a story"}]
) as stream:
    async for text in stream.text_stream:
        print(text, end="", flush=True)
```

The `model`, `max_tokens` and `messages` arguments are unchanged from the synchronous version, and `stream.text_stream` still yields the response text in pieces. He can put this block inside the coroutine that serves a player's turn.